**Half our team uses Windows laptops. What should the onboarding notes tell them about installing the `ant` CLI for Claude Platform?**

Point them to Windows Subsystem for Linux (WSL). From inside WSL, they can install `ant` with the same curl command that macOS and Linux users run:

```bash
curl -fsSL https://platform.claude.com/install/ant.sh | sh
```

Put one warning right next to it. Anyone who signs in with the CLI inside WSL, using `ant auth login`, needs to run their code inside WSL as well, because that is where the code finds the sign-in. A developer who logs in from a WSL shell should therefore launch their Claude API scripts from WSL too.